Knowing when a thread of a dynamic workflow run has finished, in Claude Managed Agents (beta), takes the right signal. Waiting for an event with the result handed to the workflow won't work, as none exists. Counting an `idle` thread as finished is also wrong, since it may resume. A client can learn that the thread is done, though not whether a result came back, from an event on the session's primary stream: `session.thread_status_terminated`.